After Hannah turned on persistent retrying for her nightly Claude Code job, one run sat for hours waiting out a capacity problem and blocked the build queue. The release manager wants patience, but with an end point.

Her job uses `CLAUDE_CODE_RETRY_WATCHDOG`, which keeps retrying `429` and `529` capacity errors in unattended sessions. Its companion variable `CLAUDE_CODE_RETRY_WATCHDOG_MAX_WAIT_MS` bounds that behavior: it is the maximum time, in milliseconds, that each API request spends waiting out those errors. Left unset, the wait has no limit, which explains the blocked queue.

For a 30-minute bound:

```bash
export CLAUDE_CODE_RETRY_WATCHDOG=1
export CLAUDE_CODE_RETRY_WATCHDOG_MAX_WAIT_MS=1800000
```

The maximum is counted for each API request. It applies when the watchdog is set and requires Claude Code v2.1.295 or later, so Hannah should check the version on her runners.